Reusing the company's existing certificate authority (CA) for a Claude Enterprise MCP tunnel would expose that CA's key to everyone with access to where the deployment keeps it. Those places are the namespace's Secrets for a Kubernetes install and the `data/` directory for a Docker Compose install. When replacing a CA that you supplied along with its key, leave the company CA out and generate a dedicated one, used by that single tunnel.